Bare tool names like "list_tasks", "send_message" or "create_issue" can conflict with other MCP (Model Context Protocol) tools. Adding the service to the name prevents the overlap, so these become "asana_list_tasks", "slack_send_message" and "github_create_issue". Anthropic gives this advice under the heading "Avoid Naming Conflicts" in the Python guide of its mcp-builder skill, found in the anthropics/skills GitHub repository.